**One result in, one result out, and the cache is gone again**

A conversation with async tools on the Claude Messages API can fall into a costly pattern: an ordinary tool result arrives, an older one is cleared, and the prompt cache is invalidated, turn after turn. The cause is async results that keep the prompt over the default `input_tokens` trigger. They stay because `clear_tool_uses_20250919`, the context editing edit, leaves async calls and all their results in place, including calls that have ended. To clear in larger batches, set `clear_at_least`.